**Q: What does the HTTP request carrying the file look like when Claude uploads to my connector? I expected the user's browser to send it and retry on errors.**

Anthropic's servers send it, and they send each file to its target at most once. This happens after your MCP server returns an upload request, the response that lists a target URL per file under the experimental `io.modelcontextprotocol/files` extension.

Every request has a `Content-Length` and the headers that you listed in the target. The body depends on the target:

* **Without a `form` field**: the body is the file itself, with a `Content-Type` only if you listed one.
* **With `form`**: the request is `multipart/form-data`.